An Enterprise admin who wants only some members to use Claude Tag, the Claude that answers in Slack, needs more than the built-in roles, because all of them come with the Claude Tag in Slack capability. If no custom roles exist, restricting by role leaves every member with a connected Claude account able to use it and shuts out only people outside that group. The way to go narrower is to create a custom role that grants or withholds the capability and to set the `Who can tag Claude` row on the Claude Tag page to `Only roles with Claude Tag access`.